**Task commands connect directly despite a pinned script**

Commands such as `curl` or `pip` in Claude Desktop on 3P on macOS and Windows can bypass the proxy even though a proxy auto-configuration script is pinned. This happens when the separate download made at sandbox start fails, or when it brings back a sign-in page or other content that is not a script. No retry occurs before the next sandbox start. Once the script can be reached again, restart Claude Desktop on that device by quitting and reopening it, so the sandboxed shell obtains the script named in `egressProxyPacUrl`.